**The `anthropic_rbac_group_member` resource: arguments and attributes**

The Anthropic Terraform provider, installed from the Terraform Registry under the source address `anthropics/anthropic`, manages an Anthropic organization and Claude Managed Agents resources as code. It is in public beta, and Anthropic warns that breaking changes may require updates to a configuration. One of its resources, `anthropic_rbac_group_member`, represents a single relationship: a User's membership in an RBAC Group.

A membership has two sides, and the schema has one required argument for each. The argument `rbac_group_id` holds the ID of the RBAC Group, and `user_id` holds the ID of the User. Both are of type String.

Neither argument can be updated in place. When the value of `rbac_group_id` changes, the resource is replaced, which means that it is destroyed and then re-created. A change to `user_id` has the same effect. Pointing a membership at another group or another person therefore produces a new resource instead of an edited one.

Alongside its two inputs, the resource has three read-only attributes, which a configuration reads but does not set. All three are Strings:

| Attribute | Meaning |
|---|---|
| `created_at` | RFC 3339 timestamp of when the User was added to the RBAC Group |
| `email` | Email of the User |
| `id` | ID of the User |

The read-only `id` is described in the same words as the required `user_id`: both are the ID of the User. The ID of the group is held in `rbac_group_id`.